`statuses[]` is the request parameter that filters the thread list of a Claude Managed Agents (beta) session by thread status. Repeat the parameter once for each status you want returned. Without it, the list contains threads of every status. This query string selects running and idle threads:

```
?statuses[]=running&statuses[]=idle
```